"Why do we have to opt in just to get told the agent is stuck?" a product manager asks. Her team builds an aquarium-care planner, and the ticket for push-style notifications lists an odd dated string as a requirement.

The string is a Claude API beta header. Beta headers give access to experimental features and new model capabilities before they become part of the standard API. The notifications come from Claude Managed Agents webhooks, which are in beta on every model, so the feature lists `managed-agents-2026-04-01` as required.

The ticket can therefore record three things. The value is exactly `managed-agents-2026-04-01`. The beta status holds on both the Claude API and Claude Platform on AWS. The event for an agent awaiting input, such as a tool permission approval or a new user message, is `session.status_idled`.